Catching the beginning of a turn in a Claude Managed Agents session depends on call order. Events emitted before a stream is open are not delivered on it, which means a client that sends first and subscribes second may lose the earliest events of that turn. The remedy, summarized as "Stream first, then send" in the `skill.md` of the Chat SDK × Managed Agents quickstart, is used in its `src/managed-agents.ts`: call `events.stream()`, and only afterwards call `events.send()`.